**My agent on Claude Managed Agents uses Claude Haiku 5.5, which I know supports `"disabled"`. So the agent can skip thinking too?**

No. Model support isn't sufficient, because the product matters as well. In Managed Agents, thinking is always on, and turning it off is available only on the Messages API. Claude Haiku 5.5 does accept `thinking.type` set to `"disabled"` in a Messages API request at `high` effort or lower, but that option doesn't extend to a Managed Agents agent. The control you have there is effort: lower it on the agent's model. Lower effort is the recommended first step for faster or cheaper responses anyway, since it leaves Claude able to think about the occasional hard request.